**Worked example: why sorted JSON keys break the field-order rule**

A script posts raw HTTP requests to Claude Models on Google Cloud (Google managed). It uses prompt caching together with Resumable Messages (beta, header `resumption-2026-10-08`), which continues a stopped turn with a resumption token. The script is written in Python but builds its own body and doesn't use the Python SDK.

For this combination, every request body must place `messages` before `resumption`, and also before any other top-level field whose value changes during the turn. This script raises `max_tokens` when it resumes, so `max_tokens` is such a field.

The original serializer:

```python
payload = json.dumps(body, sort_keys=True)
```

Alphabetical order puts `resumption` and `server_timeout_minutes` after `messages`, which is correct. It puts `max_tokens` ahead of `messages`, which violates the rule. Sorting can also rearrange the keys inside `tools` and `output_config`, and if their order differs between the requests of a turn, the request can return `resumption_request_changed`.

The corrected serializer moves `messages` to the front and sorts nothing:

```python
def serialize(body):
    rest = {k: v for k, v in body.items() if k != "messages"}
    return json.dumps({"messages": body["messages"], **rest})
```

With `messages` first, every changing top-level field follows it. The script uses this function for all requests of the turn, the first one included.

**If the script moves to an SDK.** With the Python, Go, Java, or PHP SDK, the instruction on this platform is different. Fields aren't ordered. Instead, the output limit stays at one value for the whole turn, even though a resuming request can normally change it. The setting is spelled `max_tokens` in Python, `MaxTokens` in Go, `.maxTokens()` in Java, and `maxTokens` in PHP. A ported script would drop the step that raises the limit on resume.